**Why pushed marketplace changes don't reach Claude Code users on their own**

Someone who hosts a Claude Code plugin marketplace may push a change and find that users still have the old copy. The mechanism that refreshes marketplaces and installed plugins without anyone acting, once a session has started, is called background auto-update, and a self-hosted marketplace begins with it disabled. Searching `marketplace.json` for a switch won't help, because no such field exists in that catalog file. The decision to enable it belongs to each user or to an admin.